**`/ultrareview <PR#>` repository access check**

`/ultrareview <PR#>`, run with a pull request number, was improved in Claude Code 2.1.248 (August 27, 2026). Before launching, it checked whether the GitHub account connected to the user's Claude account could access the repository. If access was missing, the command explained how to fix it rather than failing once the cloud session had already started.

```
/ultrareview <PR#>
```